**Q: One of Claude Code's keyboard shortcuts fights with my muscle memory. Can I remap it?**

You can rebind keyboard shortcuts in the interactive CLI through `~/.claude/keybindings.json`. The easiest way to reach the file is to run this in a session, which creates it or opens it:

```
/keybindings
```

Claude Code reads the file at session start and hot-reloads it when you edit it, so a change takes effect without a restart. Check the reserved shortcuts before you pick a key. Because the file lives in `~/.claude/`, your bindings apply to you in every project on that machine.